So that humans and agents can build, act, and deliver experiences on any surface, the Salesforce platform's full capabilities are exposed through Headless Toolkit. For third-party AI experiences built on that toolkit, Claude is positioned as the preferred model. The positioning comes from Claudeforce, with which Anthropic and Salesforce deepened their partnership in August 2026.